**What to record in a change log for workspace rate limits**

A provisioning tool that changes workspace limits through the Claude Rate Limits API (Admin API credentials required; setting limits is not offered on Claude Platform on AWS) can keep a history of its changes. Three properties of the API shape a useful log row.

**Store the update's response.** A `POST` to `/v1/organizations/workspaces/{workspace_id}/rate_limits/{rate_limit_id}` returns one object in the form of a `data` item from the workspace list endpoint. Its fields are `workspace_id`, `rate_limit_id`, `type`, `group`, `models` and `limits`, and `type` is `workspace_rate_limit`. Any parser written for list items can read it. It is a better record than a follow-up list request: the response always includes the changes just sent, whereas a listing fetched right afterward may not show them yet.

**Store the organization next to the ID.** A rate limit group is a set of models, or a category such as batch, that shares limits. Its ID differs among organizations, so a value like `rlt_01NwFawrTvAijwqn8AjKVBPS` is meaningful only for the organization it came from. Replaying a logged change in another organization needs a fresh lookup there. When joining log rows to other reports, match the workspace endpoint's `rate_limit_id` to the organization endpoint's `id`. They are the same identifier, and an update accepts it from either place.

**Store the time, and label it as the request time.** A successful response does not mean that the new value is enforced. Changes take effect within about an hour, and the workspace's requests are limited by the previous values until then. Someone comparing traffic with the log should read the hour after each row as a period when the earlier limit may still have applied.